New Claude users should not be handed a blank page. Anthropic suggests giving each role a list of "your first 3 tasks", either on a one-pager or through a skill distributed to them. A department champion then shows one task done twice, first as a brief prompt without connectors and then delegated with connectors to the team's tools, so people see the different output. Group training, run 1:many, uses the curriculum in Introduction to Claude Cowork. These steps bring each person to an initial success with a connector and belong to the Activation phase of Claude enablement.